**Q: How does Anthropic's canva-creator skill find the right brand template, and how does it learn which fields it can fill in?**

For Canva Enterprise accounts, the skill's Canva Connect API reference (in the small-business plugin) lists the organization's brand templates with this request:

```
GET /brand-templates?query={keyword}&ownership=organization
```

The results are then filtered to those whose `title` contains an asset-type keyword, such as "square post", "story" or "email header".

Four response fields matter. `id` is passed to autofill, the call that fills a template's variable fields and creates a design. `title` is the human-readable name, and `thumbnail.url` is a preview image. The fillable fields come from `dataset[].label`, which holds autofill field labels such as "Headline" or "ProductName". Reading brand templates is not available on Free, Pro or Teams.